A property management company is moving its tenant-ticket tools to a fresh cluster. The Argo CD install that links them to Claude uses the company's own signing authority, and certificate preparation was switched off after the first sync. The engineer needs to know when to switch it back on.

With your own CA (certificate authority), the Claude Enterprise MCP tunnel stack on Argo CD normally has `setup.skip: true`. Four cases call for one full sync with `setup.skip: false`, which runs the setup component:

- A new cluster, which is her situation
- A new CA, at the sync that replaces it
- The loss of the Secret that the setup component created
- A new tunnel ID or domain, at the sync that corrects a wrong domain or ID

After that single sync, she sets `setup.skip` back to `true`.